**Q: I'd like my MCP client to find out about two things only: when the server's set of tools changes, and when my project's config file gets updated. What would I actually send?**

A: On Model Context Protocol (MCP) version 2026-07-28, send a `subscriptions/listen` request and put this filter in its params, next to the required `_meta` field:

```json
"notifications": {
  "toolsListChanged": true,
  "resourceSubscriptions": ["file:///project/config.json"]
}
```

The object is a `SubscriptionFilter`. Setting `toolsListChanged` to true opts in to `notifications/tools/list_changed`, and the URI in `resourceSubscriptions` subscribes you to `notifications/resources/updated` for that one file. Because `promptsListChanged` and `resourcesListChanged` are left out, the server must not send prompt list or resource list change notifications on this stream. Swap in your own file's URI.